### `Sign-in timed out while waiting for you to continue` in Claude Code

This message belongs to the Claude apps gateway sign-in flow in Claude Code:

```text
Sign-in timed out while waiting for you to continue. Try again.
```

After the gateway names the account that signed in, Claude Code asks you to confirm it before saving the credential. The message appears when you left that confirmation open beyond the sign-in's own expiry and the gateway issued no refresh token to renew it. Claude Code stored nothing when you continued. Run `/login` again and confirm the account before the sign-in expires.